**Q: I assumed parallel tool calls would come back in the order Claude's code listed them, so I could match results by position. Safe?**

Don't rely on position. In the example run of the Claude Cookbook tutorial on programmatic tool calling (November 24, 2025, `claude-sonnet-4-6`), Claude's code in the code execution environment made eight parallel `get_expenses` calls. They arrived as ENG007, ENG005, ENG008, ENG006, ENG003, ENG004, ENG002, ENG001, which is not employee order.

The tutorial's Python loop links each result to its call by ID, taking `tool_use_id` from `block.id`, and sends everything back in one user message:

```python
tool_results.append(
    {
        "type": "tool_result",
        "tool_use_id": tool_use_id,
        "content": content,
    }
)

# after the loop over all blocks
messages.append({"role": "user", "content": tool_results})
```